Ines, a firmware developer, keeps a huge repository on a build box and copies folders to her laptop whenever she wants Claude's help, then copies the edits back. An SSH remote session in Claude Desktop on third-party (3P) removes that step. It requires Claude Desktop 1.40609.0 or later and a host that her administrator has allowed in `sshHostAllowlist`.

Claude Desktop connects over SSH and places a remote server and the Claude Code engine on the build box. The remote server starts the engine there with the policy from the organization's managed configuration and with the inference credential that Claude Desktop passes, if it passes one. Every file read, edit, shell command, and git operation runs on the host, in the working directory that Ines chose there. The session's interface stays in Claude Desktop on her laptop.